**Q: Preview routing in Claude for Government: what does the output show?**

It lists your tenant's routing rules in order and gives the outcome for each one for the email address you entered. A routing rule places a person who matches its condition into an organization, and rules are evaluated from top to bottom with the first match winning.

The result covers sign-in rules, which run each time a person signs in. When SCIM is connected, meaning your identity provider syncs users and groups to the tenant, the result also covers directory provisioning. For someone who already has an account, a matching rule in the preview does not tell you whether they would be moved or refused.